# Incident write-up: a PDF summarizer rejected after May 1, 2025

This is an illustrative incident about a service that summarized product manuals through the Claude Messages API.

**Symptom.** In early May 2025, some requests that included documents began to fail with a validation error, while others with similar content succeeded.

**Cause.** The service used prompt caching, which reuses prompt content across requests, and it marked cacheable content with cache control. On May 1, 2025, the Claude API began requiring cache control directly on the parent `content` block of `tool_result` and `document.source`. The service had been attaching it to blocks nested inside `document.source.content`.

**Why only some requests failed.** The API kept one backward-compatible case. When it detected cache control on the last block in `document.source.content` or `tool_result.content`, it applied that cache control to the parent block automatically. Requests that marked the final nested block passed for this reason. Requests that marked any other nested block were rejected.

**Fix.** The team moved cache control to the parent block in every request, including the requests that had been passing through the compatibility rule.

**Follow-up on document delivery.** The review also found that the service base64-encoded its PDF manuals and diagrams. Encoding had not been the only route since February 27, 2025, when the Messages API added URL source blocks that reference images and PDFs directly through a URL. The team adopted these for manuals with a URL. For files with none, it later tried the Files API, which launched in beta on May 22, 2025 and allowed a file to be uploaded and then referenced in the Messages API and the code execution tool.